Thinking off and up-front thinking off are two Claude API settings with different latency targets. The first removes the thinking tokens, which usually shortens the whole task, and it can cost a large share of quality. The second aims at time to first visible output and can cost quality as well. Some Claude models accept these settings at some effort levels, while others reject them.